Nine months after opening her pool supply store, Priya has tidy sales records and wonders why they shouldn't be enough to work out how much busier June will be.

Anthropic's Small Business plugin answers this in the seasonality reference of its inventory-planner skill, which tells Claude not to compute a seasonal factor (a multiplier on the current sales rate) with less than 400 days of history. The stated reason is that a factor derived from nine months of data is "arithmetic performed on an assumption." The result comes out looking like a real number, such as "1.6x for June", and it then gets used to buy real stock.

The reference adds that the owner already knows their season better than that number does, and that asking takes one line. So Claude is directed to ask Priya for her rough multiple instead of calculating one.